The owner of a plumbing company has campaigns already running. He needs to change how much he spends, adjust what he bids, and exclude some irrelevant searches on Google. He would like to make these edits from Claude.

Windsor.ai for Paid Media, a plugin in the Claude marketplace made by Windsor.ai, covers all three edits, according to its listing. The listing says the plugin can set budgets and bids, and that it can add negative keywords on Google Ads. Google Ads is the platform the listing names for adding negative keywords, which matches his case. The changes are made from Claude through Windsor.ai, alongside the plugin's other work of creating and reporting on campaigns.